**Troubleshooting Claude Code variables for Microsoft Foundry and Google Cloud**

*Claude Code refuses the value of `ANTHROPIC_FOUNDRY_RESOURCE`.*
Check whether the value is a URL or a host name, because Claude Code refuses both in this variable. It takes only the Microsoft Foundry resource name, for example `my-resource`. When you want to supply an address, use the alternative variable `ANTHROPIC_FOUNDRY_BASE_URL` with the full base URL, for example `https://my-resource.services.ai.azure.com/anthropic`.

*Neither Foundry address variable is set.*
`ANTHROPIC_FOUNDRY_RESOURCE` is required whenever `ANTHROPIC_FOUNDRY_BASE_URL` is absent, so one of the two has to identify the resource.

*A new Foundry API key seems to have no effect.*
Look for a leftover `ANTHROPIC_FOUNDRY_AUTH_TOKEN`. That variable holds a bearer token, such as a Microsoft Entra access token, which Claude Code sends as the `Authorization: Bearer` header. It outranks `ANTHROPIC_FOUNDRY_API_KEY`, and it also outranks the Azure default credential chain. On macOS, Linux or WSL, print it in the shell that launches `claude`, and unset it if the API key is the credential you intend to use:

```bash
echo $ANTHROPIC_FOUNDRY_AUTH_TOKEN
unset ANTHROPIC_FOUNDRY_AUTH_TOKEN
```

If the token sits under the `env` key of a settings file instead, delete it there and relaunch, since removing a variable from the file does not unset it in a running session.

*A setup for Claude Models on Google Cloud (Anthropic managed) has no workspace ID.*
`ANTHROPIC_GOOGLE_CLOUD_WORKSPACE_ID` is required. The single exception needs two conditions at once: Claude Code is v2.1.307 or later, and `ANTHROPIC_GOOGLE_CLOUD_BASE_URL`, the endpoint override, is set. An earlier version needs the workspace ID even with the override, and so does a later version without it.